The **Usage** page in Claude for Government shows the state of each usage window (5-hour and 7-day) in the text beneath the window's label. **Resets …** indicates that the window is running. **Starts when a message is sent** indicates that no window is running. The page does not refresh by itself while it stays open; selecting the refresh icon next to **Last updated** pulls in the latest figures.